**List Users and Get User**

List Users and Get User are two endpoints in the Claude API beta reference for reading an organization's membership. List Users returns the members of the organization. Get User narrows the lookup to one member, who is identified by user ID in the `{user_id}` path parameter. Both use the `GET` method, and the second path extends the first.

```
GET /v1/organizations/users
GET /v1/organizations/users/{user_id}
```